If Safari users of a Zoom Meeting SDK Web app report that they have no screen share option, the developer can send them to Chrome or Edge, or move the app to Component View, which works on earlier Safari releases. Both suggestions come from the Zoom plugin's common-issues guide in anthropics/knowledge-work-plugins, which traces the missing option to a Client View requirement: Safari 17+ running on macOS Sonoma.